**Q: My day is mostly analyzing malware samples, writing detections, and handling incidents. Which level of Claude's security verification fits that?**

Defense Access, one of the three tiers in Anthropic's Cyber Verification Program (CVP), matches that work. CVP gives verified security professionals fewer interruptions from Claude's cyber safeguards, and Defense Access covers security operations, incident response, malware analysis, detection engineering, and vulnerability triage and validation. It is meant for security teams and other employees who regularly do security work, critical infrastructure operators, open-source maintainers, bug bounty hunters, and individual researchers. Offensive work such as authorized penetration testing and exploit development is listed under a different tier, Red Team Access.